**`PERMISSION_REPLY_RE`, the verdict regex**

`PERMISSION_REPLY_RE` is a TypeScript regular expression a Claude Code channel can use to recognize remote answers to tool approval prompts:

```ts
const PERMISSION_REPLY_RE = /^\s*(y|yes|n|no)\s+([a-km-z]{5})\s*$/i
```

It matches `y abcde`, `yes abcde`, `n abcde` and `no abcde`. The group `[a-km-z]{5}` describes the request IDs that Claude Code generates: five lowercase letters, never `l`. Channels are MCP servers that push events into a session; they are in research preview, and Team and Enterprise organizations must explicitly enable them.